Base44 supports what its Claude Marketplace listing calls self-service reporting. On this app-building platform, every department can be given a dashboard that it updates itself. Teams connect to their own data and build views around the metrics they actually track, so the department that uses a dashboard is also the one that maintains it.